**Pre-launch checklist for an MCP-enabled Claude Managed Agent in Ruby**

Before shipping an agent that reaches an MCP server, go through these checks against the code below. The agent is the persistent definition, a session is one run of it, and a vault holds credentials.

```ruby
servers = [{type: "url", name: "github", url: "https://api.githubcopilot.com/mcp/"}]

builtin = {
  type: "agent_toolset_20260401",
  default_config: {permission_policy: {type: "auto"}},
  configs: [
    {name: "web_fetch", enabled: false},
    {name: "web_search", enabled: false}
  ]
}

agent = client.beta.agents.create(
  name: "GitHub Assistant",
  model: :"claude-opus-5-6",
  mcp_servers: servers,
  tools: [builtin, {type: "mcp_toolset", mcp_server_name: "github"}]
)

session = client.beta.sessions.create(
  agent: {type: "agent", id: agent.id, version: agent.version},
  environment_id: environment.id,
  async_tools: {type: "enabled"},
  vault_ids: [vault.id]
)
```

- **The names match.** `mcp_server_name` in the `mcp_toolset` entry refers to the server by the `name` given in `mcp_servers`. Both say `"github"` here.
- **The server entry holds no secret.** It lists a type, a name and a URL. Authentication belongs in a vault.
- **The session brings the vault.** `vault_ids` is an array, so one or several vaults can be attached when the session is created. They should contain credentials for the MCP server URLs that the agent declares.
- **The built-in toolset is set deliberately.** It shares the `tools` array with the MCP toolset. Its `default_config` makes `auto` the default permission policy, and `configs` switches off `web_fetch` and `web_search`. Set `enabled` to true on those only when the job needs the web.
- **Creation stays out of the request path.** Run `client.beta.agents.create` during setup, store the agent ID, and pass it to each new session.